**My system prompt is tiny, around 300 tokens. Is prompt caching going to do anything for it on Claude Sonnet 5.5?**

Not at that size. Prompt caching on Claude Sonnet 5.5 has a minimum cacheable prompt length of 512 tokens, and a 300-token prompt falls short of it. Once the prompt you want cached reaches 512 tokens, it meets the minimum. Note that the threshold is counted in tokens rather than words or characters. For prompts that do qualify, Claude Sonnet 5.5 bills cache reads at $0.10 per million tokens, against $2 per million for regular input. The 512 figure is the one stated for Claude Sonnet 5.5, so look up the minimum separately for any other model.